`IP validation failed` is what the proxy of a Claude Enterprise MCP tunnel logs for an address outside its allowed ranges, because it connects only to addresses inside an allowed range. The default allows the RFC 1918 private ranges and nothing else, and you can allow another address range. A separate restriction covers the IP version: the proxy reaches MCP servers over IPv4 only.